The `cold-start-interview` skill, which runs setup for the ai-governance-legal plugin in Anthropic's claude-for-legal repository, adapts its escalation questions for public-sector and legal aid practices. Legal aid and clinic users are routed toward a supervision-model framing in Part 4 of the interview, covering who supervises and when a matter goes up to the supervising attorney. For government users, the skill says to adapt by asking who inside the agency or office owns approval above the attorney's authority.